**I assumed the only way to learn a Claude model's limits was to read its web page and copy the numbers into a config file. Can a program ask for them?**

A program can. The Models API, part of the Claude API, lets you query a model's limits and capabilities from code, so a hand-copied table is not your only option. Its reference is at https://platform.claude.com/docs/en/api/models/list

This is handy when an application works with several models, for example Claude Sonnet 5.6 (`claude-sonnet-5-6`) next to Claude Opus 5.6 or Claude Haiku 5.5, and needs to know what each one supports. Your code can look up that information through the Models API and act on the result.